**How do I rerun the database migration for self-hosted Managed Agents? I see `the database has not applied` at startup, and the console has no risk detection.**

Running the migration again is the right fix for that log line. The steps depend on how the server is deployed.

**Kubernetes:** Apply the change to your deployment, which runs the migration.

**Docker Compose:** Run these two commands in order:

```bash
docker compose up -d
docker compose restart cma-server
```

Run `docker compose up` only in a terminal with no `ANTHROPIC_`, `CMA_`, `SSL_CERT_`, or proxy variables set, and with the same `COMPOSE_FILE` value or `-f` options that started the stack.

**Any other deployment:** Run `cma-server migrate`, and then restart the servers.